**Code tab sessions and Cowork monitoring**

An admin who configures OpenTelemetry export for Cowork shouldn't expect that configuration to cover Code tab sessions, which fall outside it. What it does cover on a user's computer is each Cowork session run in Claude Desktop 1.1.4173 or later. The configuration in question is the set of Cowork collector settings that Team and Enterprise organizations enter in Data and privacy, under Monitoring.